Code that holds a `JsonValue` from the Anthropic Java SDK often needs a different action for each JSON type. Every case has a matching method: `visitNull()` for null, `visitBoolean(boolean value)` for a boolean, `visitNumber(Number value)` for a number, and `visitString`, `visitArray`, `visitObject` and `visitMissing` for strings, arrays, objects and missing values.

```java
String result = secretPropertyValue.accept(new JsonValue.Visitor<>() {
    @Override
    public String visitNull() {
        return "It's null!";
    }
});
```

This example handles only null for the `JsonValue` named `secretPropertyValue`, so other types reach `visitDefault`, which throws by default. All of these methods belong to `JsonValue.Visitor`, passed to `accept(...)`.